Seedance 2.0 Reference-to-Video (R2V), as the QuickDesign skill describes it, renders at `480p`, `720p` or `1080p`. The skill, part of the quickdesign plugin in anthropics/claude-plugins-community, defaults to `1080p` for all UGC (user-generated-content style) videos. It acknowledges that `720p` is meaningfully cheaper but says the lower resolution comes out soft on faces.